A computational chemist runs two kinds of jobs through a Model Context Protocol (MCP) server: property checks that take a few minutes each, and library-wide analyses that run for hours. She wants to launch several short ones at once and look in on them, and she wants to be alerted when a long one finishes so that her agent is not blocked.

The tasks design in SEP-1686, created on 2025-10-20, covered the first wish: concurrent, pollable tool calls for operations in the range of a few minutes, queried through a task ID. For hours-long analyses that would ideally use push notifications, it offered only a framework that could be extended to support them. SEP-1686 records the experimental feature in the `2025-11-25` specification, so she should consult the current specification; the draft moves tasks to the `io.modelcontextprotocol/tasks` extension.